Two Claude API list endpoints can both take a `page` cursor and return `next_page`, the scheme used by most Claude Managed Agents (beta) lists, and still differ in their response fields. Some add a boolean beside the cursor and others don't, so client code should not assume that it is always there. Checking the reference page of the specific endpoint settles the question. The extra boolean is `has_more`.